The AWS console on a translation agency developer's laptop always opens in whichever region she used last. She is about to make an encryption key for the workspace behind the agency's glossary assistant and hasn't looked at the region selector.

For a customer-managed encryption key (CMEK) on Claude Platform on AWS, two locations matter. The key belongs in the AWS account that hosts the organization, and in the same region as the workspace.

In the AWS KMS console, she switches to that region first, then opens **Customer managed keys** and clicks **Create key**. From a terminal, the region goes in `--region`, with the key policy saved as `key-policy.json`:

```bash
aws kms create-key \
  --region <REGION> \
  --description "Anthropic CMEK" \
  --key-usage ENCRYPT_DECRYPT \
  --policy file://key-policy.json
```

A multi-Region key isn't a way around this, because Anthropic rejects those.